**No path checks in the demonstration stores**

An in-memory store keeps a sample self-contained, but it is not ready for production. Anthropic's Go, PHP and Ruby examples for Claude's persistent memory use such a store, and it omits the validation that confines paths to `/memories`. A real handler needs that check and your own storage in place of the demo. The loop also differs by language. Ruby and Go code manages the tool-use loop directly because those SDKs lack a memory tool helper, whereas PHP passes your handler closure to the generic `BetaRunnableTool`.